**Comparison: the $7,000 and $45,000 figures in Claude Startups**

Anthropic's October 6, 2026 expansion of Claude Startups, its program for founders building on Claude, came with two headline amounts. Both are ceilings, and they measure different things. The first covers Claude products and credits. The second covers the Claude Startup Stack, which was new with the expansion: a set of benefits for the tools a startup runs on, ranging from sales to design to data engineering.

| | Claude products and credits | Claude Startup Stack |
|---|---|---|
| Stated value | Up to $7,000 | Up to $45,000 |
| What members get | A year of Claude Team and an API credit | Discounts and credits from companies building with Claude |
| Basis of the figure | Five Premium seats at $100 per seat per month, billed annually ($6,000), plus a one-time $1,000 credit | Combined maximum value of all offers at partner list prices as of September 2026 |
| What changes the actual value | Number and type of seats | Offers redeemed, plan and team size |
| Terms | Credits are subject to Anthropic's Supplemental Credit Terms | Offers are provided by partners and subject to their terms |

The $7,000 figure describes one specific configuration: a company takes five Premium seats for the year, a benefit reserved for companies new to Team, and receives the credit. The $45,000 figure adds every partner offer together at its maximum value. Anthropic cautions that a company may not be able to receive or combine all Stack offers, so a given member's total can fall below that sum.